**Troubleshooting call theme analysis in Claude Cowork**

These entries apply when Claude Cowork reads a folder of customer call transcripts and writes a one-page themes brief.

**The Sales plugin isn't available to me.** If an admin manages plugins, this plugin, with its 8 skills for account research, call prep, pipeline review and account health, may not be available yet. Carry on without it, because nothing in the transcript themes workflow requires it.

**I was about to run `/pipeline-review` for themes.** That Sales plugin skill has a different job: it scores account health from usage, tickets, NPS and the success plan. The skill for clustering transcripts is `/call-summary`.

**I want themes tied to the accounts in Salesforce.** Set up the Salesforce connector under Customize → Connectors, the same place where Google Drive is connected. It lets Cowork read call notes logged to the opportunity, so themes link back to accounts. Permissions and access remain under your control.

**The brief doesn't look or sound like ours.** Drop a brief you like into the working folder. Cowork matches the structure and voice of the example.

**I don't know which parts of the draft to check.** Add "flag anything you're not confident about" to the prompt, then start your review at the flagged passages.

**Each region reports different theme names.** Share one customized `/call-summary` skill. A customized version carries your taxonomy, segment splits and brief format, so anyone on the CS or sales team can run it on their own calls and product hears the same theme names from every region.